**Q: What has to be shown when someone says they were punished for complaining about discrimination, per the claim-chart skill?**

That is Title VII retaliation. The element templates for the claim-chart skill in Anthropic's claude-for-legal repository draw the baseline from *Burlington N. & S. F. R. Co. v. White*, 548 U.S. 53 (2006), and *University of Texas Southwestern Med. Ctr. v. Nassar*, 570 U.S. 338 (2013). There are three prima facie elements:

1. Protected activity, meaning opposing discrimination or participating in a proceeding.
2. A materially adverse action, one that would dissuade a reasonable employee from engaging in protected activity.
3. A but-for causal connection between the protected activity and the adverse action.

The file treats these as a baseline, with the jurisdiction's pattern jury instruction or governing statute controlling.